# Questions and Answers on the MCP Tasks Design in SEP-1686

**What is SEP-1686?**
It is the Model Context Protocol (MCP) proposal, created 2025-10-20, that introduced tasks: a primitive attached to another request so that its state and result can be queried later. It has Final status and stands as a historical record of the experimental feature in the `2025-11-25` specification. Changes after finalization are absent from it, so the current specification settles what is required today.

**Did the proposal have servers declare a tasks capability?**
No. In contrast to tools, resources and prompts, tasks were designed without capability negotiation, so that support could degrade gracefully and differ from one request to the next.

**How was a client supposed to discover support?**
Discovery happened through use. The client tried task augmentation optimistically, attempted `tasks/get`, treated resulting errors as evidence of missing support, and handled the direct response instead. This removed the need for complex handshakes or feature-detection protocols.

**Could a reliable transport have replaced tasks?**
The SEP said it could not. A transport-level retry shows that the connection is alive, but it does not answer whether one particular request is still running. After progress notifications stop, a busy server and a lost request look the same to the client.

**Why did the transport in use matter?**
Each transport would have needed its own mechanism. Proposals for the sHTTP transport adjusted stream management and retry semantics, but stdio offers no equivalent extension points. Operations in the data layer carry the same semantics on every transport.

**Which concerns belonged to the data layer?**
The SEP named deferred result retrieval and active status checks. It also treated retrieving a result more than once, specifying a retention duration and handling cleanup as independent of how messages are delivered.